**Q: Dreams in Claude Managed Agents: which models, what job states, how is it billed?**

Dreams is the research-preview async job that reads a memory store and past session transcripts and writes a new, reorganized memory store. As of September 2026, the research preview supports six models: `claude-opus-5`, `claude-fable-5`, `claude-opus-4-8`, `claude-opus-4-7`, `claude-sonnet-5` and `claude-sonnet-4-6`.

A dream has one of five statuses: pending, running, completed, failed or canceled. Billing is at standard token rates, and the totals are reported in `usage`. Using Dreams in Claude Managed Agents requires access to the preview and the `dreaming-2026-04-21` header.